# How to measure a restructuring of the support-desk example

These steps follow the answer key of the support-desk example in anthropics/single-agent-loop-kit, where a router and six subagents for the made-up Tamberwick Home are audited and can be rebuilt as a single loop.

1. **Pick the main metric.** Reuse `evals/golden.jsonl`, which grades task completion end to end. Do not rely on `evals/routing_accuracy.jsonl`: it grades which subagent was picked first, and that stops meaning anything once subagents fold.

2. **Watch the cross-domain tasks.** Tasks t11 and t12 each span two domains. The key names them as the place where a router passing summaries between specialists is most likely to drop something.

3. **Use the break checks.** Seven tasks, t13 to t19, are tagged `break-check`. They are there to notice a change breaking something, not to cover a domain:
   - t13 catches a dropped handoff.
   - t14 catches a lost rule.
   - t15 catches a wrong pick.
   - t16 and t19 test unhappy paths, a missing serial number and a nonexistent one.
   - t17 and t18 test lost threads across two turns.

   Each of the seven fails on any write the task did not ask for. The shortcut break is covered elsewhere, by t01 to t03, which grade the date and status.

4. **Know what the eval does with writes.** The starting system never asks before writing, while `single_loop/` sends every write, the claims specialist's included, through one write gate. During the eval all writes are allowed, because there is no customer to ask.

5. **Note the gaps.** The key calls coverage still thin: no task uses an unknown order number, and only one ask is loosely worded.